**Model is on `bedrock-mantle`. Do I still write `InvokeModel` calls?**

No. `InvokeModel` and `Converse` are the APIs of Amazon Bedrock's `bedrock-runtime` endpoint. For Claude models available on `bedrock-mantle`, the integration to use is called Claude in Amazon Bedrock, and it works through the Messages API at this path:

```
/anthropic/v1/messages
```

The streaming format differs as well. Claude in Amazon Bedrock streams with SSE, whereas `bedrock-runtime` uses AWS event-stream encoding. If you have code that reads streamed responses from `bedrock-runtime`, expect SSE instead when you work against `bedrock-mantle`.